**What happens after you type in the fakechat browser page**

Typing `what's in my working directory?` into the fakechat UI produces a line in the Claude Code terminal that reads `← fakechat · web: what's in my working directory?`. Claude's answer travels back to the browser through the `reply` tool of this research preview demo channel, and the first use may need your approval at a permission prompt. The terminal line is the display for you. The model gets a channel event labeled with the plugin's scoped server name, written as `<channel source="plugin:fakechat:fakechat">`.